Two developers at a ferry-timetable startup disagree about how Claude should inspect their commits. One has drafted a fixed checklist of exact commands. The other points out that a styling tweak and a fare-calculation change call for different kinds of attention.

The second view matches how an Agent Skill on Claude Platform should handle this. Where several approaches are valid, decisions depend on context, and heuristics guide the work, the Skill's `SKILL.md` should use high-freedom instructions, which are written as plain text instead of scripts. A code review process is a typical case:

```markdown
## Code review process

1. Analyze the code structure and organization
2. Check for potential bugs or edge cases
3. Suggest improvements for readability and maintainability
4. Verify adherence to project conventions
```

These four steps say what to examine and leave Claude to judge each commit in context.